When a model is missing from Claude's model menu, two things can explain it. At work, an admin may have chosen which models show up there. The other factor is the Claude plan, which governs model access as well as the size of the usage limit. Haiku and Sonnet come with Free, while Opus and extra usage headroom come with paid plans. Access to Fable varies from plan to plan, and some plans run it on usage credits.